A compiler, a diff or a test suite should be the referee of whether migrated code is right, since scripts make that verification mechanical. Review should be adversarial: it consumes tokens, but the cost is often worth paying, and it makes longer-running tasks possible. Anthropic pairs these two recommendations as a single best practice in "How Anthropic runs large-scale code migrations with Claude Code," its article of July 16, 2026.